Which field gives a hard limit on tokens when a Claude API request has a fixed thinking budget? The answer is `max_tokens`. A request to Claude Haiku 4.5 with a budget of 4,000 can end up using under 4,000 thinking tokens or over 4,000, because the budget itself is unenforced. That budget is `budget_tokens`, the field that belongs to extended thinking, the deprecated setting with thinking type `"enabled"`.